# Design note: which pruning rules in a Claude cost search rest on assumptions

A cost search over Claude model tiers (rows) and effort levels (columns) saves money by skipping cells. The skips differ in how much they take on trust.

**Discarding a row after a pass assumes nothing about quality.** When a cell clears the quality floor, the minimum acceptable eval score, it becomes the incumbent with cost c*. The walk abandons the rest of that tier and moves one tier down, entering only cells projected below c*. Any higher-effort cell in the abandoned row is more expensive than the cell that passed. Its score is therefore irrelevant: above or below the floor, it cannot displace the incumbent. The rule holds even when quality moves up and down unevenly as effort increases.

**Skipping lower tiers after a fail does assume something.** If tier k misses the floor at effort e, smaller tiers are presumed to miss at e too. This is tier monotonicity. No equally strong claim is made about effort: quality is only weakly monotone in it, so once an incumbent exists the walk goes at most one or two notches right, and only into cells projected under c*.

**Skipping by projected cost depends on the projection.** An estimate can be wrong in either direction. One measured program based its early projections on figures that turned out about 2× optimistic, and estimates that are too low prune too little. Priors alone are never an acceptable basis.

For that reason a pruned cell is treated as postponed, not removed. If the projections are recalibrated and the cell now comes in under c*, it returns to the list of candidates.